**What drives the cost of co-browsing with Zoom**

Minutes are the unit to plan around when budgeting for shared browsing between agents and customers, because charges accrue per cobrowse minute. Running the service also takes SDK Universal Credits, and further pricing information is published at https://zoom.us/pricing/sdk. That is how the Zoom plugin's customer support co-browsing guide, under its cost considerations, describes paying for the Zoom Cobrowse SDK.